**Valid requests start failing after a self-imposed cap is hit**

A team caps what one workspace may spend on the Claude API, and later its well-formed calls begin to fail. Once usage reaches a spend limit the customer set, at organization or workspace level, the API answers with HTTP 400. If the capped workspace is the Claude Code workspace, the team may see 429 rather than 400, because that workspace is the exception to the rule.